From his office desktop, a backend developer named Tobiah has Claude send a schema update to two remote Claude Code sessions. One is on a laptop that is closed in his bag. For the other, a cloud session, the result starts with `Not sent`. He wonders which note will get there.

The condition shown in the `/list-agents` listing explains each cross-session message:

- **`offline`** (a session on another machine): the message goes through, but arrives only after that session's machine reconnects.
- **`can't receive cross-session messages`** (a cloud or other-machine session): the message doesn't leave this machine, and the result under the `SendMessage` tool begins `Not sent`.

Tobiah's laptop session, listed as `offline`, gets the update once the laptop reconnects. The note for the cloud session never left his desktop.